**When I list Managed Agents sessions on Amazon Bedrock, do I get each session's whole agent definition back? And how do I tell the session ID from the agent ID?**

You don't get the whole agent. In a response from the beta List Sessions (Amazon Bedrock) endpoint, the `agent` object holds only the `id` and `version` of the agent that the session was created from. To read the session's copy of the agent, retrieve that session.

The session's own ID is the top-level `id` of each item, and it starts with `sesn_`. The agent's ID is nested inside `agent`:

```json
"id": "sesn_011CZkZAtmR3yMPDzynEDxu7",
"agent": {
  "id": "agent_011CZkYpogX7uDKUyvBTophP",
  "version": 1
}
```

Here session `sesn_011CZkZAtmR3yMPDzynEDxu7` was created from version 1 of agent `agent_011CZkYpogX7uDKUyvBTophP`.